**Q: If my MCP server's `/.well-known` discovery endpoint is unreachable when Claude's cached copy goes stale, do all my users' connections drop?**

Not immediately. Claude caches your protected resource metadata and the authorization-server metadata with a staleness window of about five minutes by default, and it refreshes that cache lazily. The first authorization that successfully re-runs discovery after the window has elapsed picks up the new value, and the value then propagates to everyone using that server URL. When a refresh fails, Claude serves the stale entry and tries again on a later request. An unreachable discovery endpoint therefore doesn't immediately break existing connections. It only delays any metadata change you were rolling out.